# Briefing: The Example DOCX Skill in "How to create Skills"

**What it is.** Anthropic's article "How to create Skills: Key steps, limitations, and examples" (November 19, 2025) includes a skill for working with Word documents. A skill is a SKILL.md file of custom instructions that extends Claude's capabilities for a task.

**Why Anthropic holds it up as strong.** The article gives three reasons. A clear decision tree routes Claude to the right workflow based on task type. Progressive disclosure keeps the main file lean, with detailed implementation files referenced only when they are needed. Concrete good and bad examples show exactly how to carry out complex patterns like tracked changes.

**What it needs installed.** Five dependencies are required, each to be installed if it is not available:

| Purpose | Dependency | Install command |
|---|---|---|
| Secure XML parsing | defusedxml | `pip install defusedxml` |
| Creating new documents | docx | `npm install -g docx` |
| Text extraction | pandoc | `sudo apt-get install pandoc` |
| PDF conversion | LibreOffice | `sudo apt-get install libreoffice` |
| PDF to images with `pdftoppm` | Poppler | `sudo apt-get install poppler-utils` |

**How it wants code written.** Under a heading marked important, the skill tells Claude to keep generated code for DOCX operations concise. Verbose variable names, redundant operations and unnecessary print statements are all to be avoided.

**A sample of its detail.** For visual checks, the skill documents the page-range options of `pdftoppm`. The first page to convert is set with `-f N` and the last with `-l N`:

```bash
pdftoppm -jpeg -r 150 -f 2 -l 5 document.pdf page
```

Only pages 2-5 are converted by that command.